**Worked Example: A Scheduled Agent in Runlayer and Who Bills for It**

Suppose a team wants an agent that does a recurring job in a business system the company already uses, and it builds that agent in Runlayer, the Claude-powered AI security and enablement platform.

*Access.* The team turns to Skills and Connectors, the feature that gives employees and agents approved access to a catalog of skills and more than 200 MCPs (Model Context Protocol connections). The aim of that access is real work in existing business systems, which is what the team needs.

*Configuration.* In Runlayer Agents, the team gives its agent a connector and a skill, and it could add subagents too. Because the job recurs, the team runs the agent on a schedule, although an event trigger is also available. One click turns the agent on in Slack.

*Protection.* Runlayer says that its Runtime Security feature protects a business from rogue agent actions. Its examples are prompt injection, credential and PII (personally identifiable information) exposure, data exfiltration and intent drift.

*Billing.* Assume that Anthropic bills the company's Claude Platform organization directly. That meets the condition for linked billing, a beta capability, so the company can link the organization in Runlayer. From then on, the bill for Claude usage in Runlayer comes from Anthropic. The company may draw on an existing Anthropic commitment or choose to pay as you go, keeping in mind that some credits can't be used. If Runlayer charges the company a subscription, that charge is billed separately.